**Worked Example: A Community Q&A Night with Discord Messages Skills by Automations.app**

Suppose the organizer of a Discord community is planning a Q&A night and has added the plugin Discord Messages Skills by Automations.app to Claude. One fact shapes the whole process. According to its listing, the plugin's 15 skills are instruction-only, with no account connection or sending. They draft channel messages, announcements, replies, forum posts, event reminders and community notices, and posting the text happens outside the plugin.

**Step 1: Promote the event.** The organizer starts with `discord-community-event-promotions` for the promotion copy and agenda. This skill writes with exact time zones and verified access details. It also drafts reminders and attendance copy, and it would supply cancellation copy if the night were called off.

**Step 2: Give the discussion a home.** For a forum post on the night's theme, the organizer uses `discord-forum-post-design`. The skill is meant for organized community discussions and support, and it supplies a title, a first message, useful tags and follow-up questions.

**Step 3: Post the drafts.** Since the plugin is not connected to any account and cannot send messages, the organizer posts each draft in Discord.

**Step 4: Review how the communication went.** Afterward, `discord-community-reporting` summarizes the community's communication outcomes, provided they are authorized and aggregate. It then suggests editorial improvements, which the organizer can apply to the copy for a later event. The skill does this work without profiling members and without private scraping.